To check a particular branch tip or one specific commit of a GitHub-hosted plugin marketplace, a Claude Enterprise organization passes the branch name or the complete 40-character commit SHA in `ref` when calling the Plugins API's Validate Plugin Marketplace Repository endpoint. The parameter is optional and may be a string or null. Leaving it out selects whichever branch a claude.ai synchronization would use, typically the default one; when it is a different branch, the returned report identifies it in its own `ref` field.